Capacity constraints in Claude are not outages. During a capacity constraint the system is functioning normally but is managing high demand across all users. The condition is temporary and typically resolves as demand patterns shift throughout the day. A user who sees the message "Due to unexpected capacity constraints, Claude is unable to respond to your message. Please try again soon." should try again in a few minutes.